`MCP_OAUTH_CALLBACK_PORT` is an environment variable that Claude Code reads to pick a fixed port for the OAuth redirect callback. It applies when you add an MCP server that uses pre-configured OAuth credentials, and it is an alternative to passing the `--callback-port` flag. The port number below is only an example value.

```bash
export MCP_OAUTH_CALLBACK_PORT="8080"
```